**Transfers to countries recognized by the European Commission**

Some countries have been recognized by the European Commission as maintaining adequate standards of data protection. When Anthropic moves data from Claude Free, Pro or Max accounts, or from Claude Code used with those accounts, out of the UK or the European Economic Area (EEA) to such a country, that recognition is a basis for the protection. Anthropic refers to this safeguard as adequacy decisions and lists it next to Standard Contractual Clauses (SCCs).